After moving its lecture-notes summarizer to Claude on Vertex AI, a university lab pulls its organization's spending report and concludes that the tool costs almost nothing. That conclusion is unsafe. The Usage and Cost Analytics documentation does not list Amazon Bedrock, Vertex AI or Microsoft Foundry traffic, so reports from `GET /v1/organizations/analytics/usage` and `GET /v1/organizations/analytics/cost` should not be assumed to cover those platforms.

The lab should first ask whether its Vertex AI traffic shows up in an organization whose usage reports it holds a credential for. If it doesn't, two other routes remain. One is to profile from the `usage` objects that the application has logged from Claude's responses. The other is the cloud platform's own billing view. The same check applies to code that targets Amazon Bedrock or Microsoft Foundry.